On Friday, a veterinary-clinic scheduling assistant running on Claude Opus 5.6 is due to ship with a lower effort level, the main control for how readily Claude reasons. The developer tried three chats by hand, liked the speed, and is ready to merge.

Three chats are thin evidence, because with adaptive thinking Claude decides afresh on each request whether to think and for how long. The way to evaluate the change is a paired run: send the same requests once with the change and once without it. Then compare four measures:

1. How often Claude thinks
2. Output tokens
3. Latency
4. Answer quality

For the amount of reasoning, the Messages API response gives `thinking_tokens` under `output_tokens_details` in `usage`. Following that number across a sample of real booking traffic shows what the new setting did. The same test applies to a prompt edit.